`max_turns=1` is the setting that the Claude Cookbook's scheduled repository reviewer uses to trigger its failure path on purpose, since one full review cannot fit in a single turn. The Claude Agent SDK for Python raises `ResultError` with subtype `error_max_turns` and terminal reason `max_turns`. The failed run still consumes cost, and the notebook prints a `REVIEW-CYCLE-INCOMPLETE` line with no completion line.

```python
await run_review(
    repo=REPO_DIR,
    label="induced",
    prompt=FIRST_PROMPT,
    schema=FIRST_REVIEW_SCHEMA,
    max_turns=1,
)
```

`run_review` is the recipe's helper for running one review.